**`overloaded_error` and `enforced_spend_limit_reached`: opposite retry rules**

503 `overloaded_error` and 429 `enforced_spend_limit_reached` call for different handling in Claude Platform linked billing (beta). The 503 should be retried with backoff, and when the response includes a `retry-after` header, the wait should be at least that long. The 429 means that your organization hit its usage tier's monthly spend cap, so sending the Claude API request again doesn't help. Switching it to a request that you pay for doesn't help either.